**Picking one of my saved environments in Claude Desktop now gives `Couldn’t switch environments: the Local environment isn’t available anymore.` My old sessions won't continue either. What now?**

Saved local environments show that error when an administrator has turned off local sessions on a managed device. The same restriction explains your older work: trying to continue an existing local session in the Code tab brings up a message that local sessions aren't available on this device. You may also notice that new sessions default to the first SSH connection, if one is configured.

Select an SSH or cloud environment instead, or contact your IT team.